The Model Context Protocol specification defines a broader feature set than Claude's Messages API can use over a direct server connection today. Calling a server's tools works, and the rest of the specification's features are currently unsupported. This limit belongs to the MCP connector, the beta feature that a request configures with `mcp_servers` and an `mcp_toolset`.